**Claude Science: Life sciences** is a plugin set in Claude, and adding it can set up the PubMed, bioRxiv, Clinical Trials, and ChEMBL connectors, which let Claude use those outside services. On a Pro, Max, or Ultra plan, Claude connects them when you add the set, if **Create and edit files** and **Use the internet while making files** are on. On Team and Enterprise plans, Claude can connect them for members when an Owner turns the set on.